Preparing a short talk for her university math club, a graduate student needs a one-line summary of how an automated proof solver changes its strategy for weaker and stronger models. Her example is the math-olympiad skill, a Claude Code plugin from the anthropics/claude-plugins-official repository that solves competition problems and checks them adversarially.

Its file `model_tier_defaults.md` gives each tier a short characterization. For Haiku it says "Width compensates for per-sample noise" and adds that "Scaffolding is where the leverage is," so many attempts and a structured procedure make up for less reliable single samples. Sonnet gets a single word: "Balanced." Opus is summarized as "Depth." Because the file considers each Opus sample strong, the effort goes into making the adversarial pass, in which verifiers attack the proof, harder. Her slide can read: width for Haiku, balance for Sonnet, depth for Opus.